**`code_execution` in the `tools` of a follow-up request**

`code_execution` is the tool that runs Claude's script in programmatic tool calling on the Claude API (version `code_execution_20260120` or later). After the script pauses for a tool result, it can resume only when the continuation request lists this tool again:

```json
{"type": "code_execution_20260120", "name": "code_execution"}
```

The same `tools` array has a second role. Whatever definitions it contains are the ones available to Claude and to the running code for the remainder of the turn. Sending the array from the original request covers both needs.